**Naming special keys for the computer toolset**

Capitalization does not matter when naming a key to press through the Claude Messages API's `computer` toolset. Supported common names include the four directions "Up", "Down", "Left" and "Right"; the navigation keys "Home", "End", "Page_Up" and "Page_Down"; the deletion keys "Delete" and "BackSpace"; and "Return", "Tab" and "Escape". These names and the case-insensitive matching belong to the action called `key`.

```json
{ "text": "Return" }
```